**Evaluation Framework sheet in the program toolkit example**

The Evaluation Framework is the measurement-plan sheet in the Excel workbook that Claude built in Claude Academy's program toolkit example. It had 12 indicators, covering process, outcome, impact and satisfaction measures. Each indicator showed its target, data source, collection method, frequency, responsible party and current status. Data validation dropdowns offered On Track, Needs Attention and In Progress, and the status was color-coded.